The Claude Tag API changes the settings that control whether Claude is on in Slack and how it behaves there. It is in beta, and only Claude Enterprise organizations can use it. Its beta header is `experimental-claude-tag-2026-10-21`. In the Python SDK, its Slack channel and workspace methods sit under the `client.beta.organization.claude_tag` namespace.